A chat interface can show users how Claude approached a question first and the reply second. It does so by requesting a readable account of the reasoning, with `display` set to `"summarized"` in the Messages API `thinking` field, and rendering that text from the stream as it comes in. The summary does not change the cost. With Claude Sonnet 5.6 or Claude Opus 5.6, it comes only once reasoning has finished. The technique is known as streaming thinking summaries.